**Q: Checking my understanding of the claude-automation-recommender skill: a GitHub remote plus `@aws-sdk/*` and `@sentry/*` packages would match three separate MCP servers in its detection table?**

Yes, three. The skill is part of the claude-code-setup plugin in anthropics/claude-plugins-official, and its quick-reference detection patterns pair codebase clues with MCP (Model Context Protocol) servers, which connect Claude to external tools and services. A GitHub remote suggests GitHub MCP, `@aws-sdk/*` packages suggest AWS MCP, and `@sentry/*` packages suggest Sentry MCP. If the repository also had `.linear` or Linear references, a fourth row would match and suggest Linear MCP. Matching rows may outnumber the final suggestions, since the plugin's README says that Claude recommends the top 1-2 automations in each category, and MCP servers form one category.